`max_items` is an optional Number argument of `anthropic_workspace_rate_limits`, the Anthropic Terraform provider's data source for a workspace's rate-limit entries. It sets the maximum number of items to fetch. All items are fetched when the argument is unset or when it is 0. The following block fetches at most 10:

```hcl
data "anthropic_workspace_rate_limits" "example" {
  workspace_id = "<workspace ID>"
  max_items    = 10
}
```